Two restrictions decide whether a Claude Office add-in setting can be delivered per user as a directory extension on an organization's own Entra app. The first is length: values are capped at 256 characters, which sends most `access_policies` arrays to the manifest or a bootstrap endpoint's response. The second is a list of manifest-only keys, namely `allow_1p`, `gateway_auth_source`, `entra_scope`, `graph_cloud`, `graph_client_id` and `entra_sso`. Every other config key works in this bring-your-own Entra app arrangement.